**Q: I have `oauth.clientId` on a Claude Desktop `managedMcpServers` entry. How do I say which server issues the tokens?**

That server is the authorization server, and you can name it in three ways in an MDM or bootstrap configuration. Alongside `oauth.clientId`, set one of these:

1. `oauth.tenantId` together with `oauth.scope`, for Microsoft Entra ID
2. A single `oauth.authorizationServer` entry
3. `oauth.authorizationUrl` together with `oauth.tokenUrl`

Listing several `oauth.authorizationServer` entries works differently from listing one. In that case, the authorization server that Claude Desktop discovers for the managed MCP server has to match one of the entries on your list.